**Q: Elation Health's Clinical Insights was built on Claude from day one, right?**

No. Clinical Insights, the chart search and summary feature in Elation Health's electronic health record, first launched in September 2025 with another model provider and was migrated to Claude later. Anthropic's customer story says the first version already helped clinicians, but three challenges limited it. Speed was one: the median time to first results was 26 seconds, too slow for tightly scheduled primary care visits. Trust was another, since clinicians needed summaries with clear citations back to source chart data so they could verify every statement at a glance. The third was fit for regulated healthcare workflows, where models must operate within HIPAA-compliant environments and strict governance frameworks.